**Three fonts on a dark background**

Numbers and wallet addresses are set in IBM Plex Mono, headings in Syne, and body and interface text in DM Sans. All three come from Google Fonts, with system-ui as the fallback when they cannot be had. They appear on a dark financial design, where cards use the surface color `#13161b` over a `#0d0f12` page background. This is the look specified for the "Reconciliation Gaps" HTML page output by tres-recon-gaps, a skill within the TRES Finance plugin for Claude Code.